**I found entries called `api-request-route` in my session store and I didn't write them. What are they, and do forks carry them over?**

They are expected. Claude Agent SDK for TypeScript 0.3.337 added `api-request-route` entries to transcripts and to session stores. They name the API provider that a conversation may have used. Take "may" literally when you interpret one.

Forks do carry them: `forkSession` copies these entries. If you parse transcripts or maintain a session store adapter, make sure your code handles `api-request-route` entries on 0.3.337 and newer, in forked sessions as well as in the originals.